Sanjay is a cloud engineer at a media company that uses Claude Platform on AWS. A colleague's snippet for switching on organization activity recording uses a bearer key and `api.anthropic.com`, and Sanjay needs a version for AWS credentials.

On Claude Platform on AWS, the Compliance API can be enabled with a request signed with AWS Signature Version 4 (SigV4) and sent to the regional host:

```bash
curl https://aws-external-anthropic.$AWS_REGION.api.aws/v1/organizations/compliance_settings \
    -H 'Content-Type: application/json' \
    -H 'anthropic-version: 2026-10-21' \
    --aws-sigv4 "aws:amz:$AWS_REGION:aws-external-anthropic" \
    --user "$AWS_ACCESS_KEY_ID:$AWS_SECRET_ACCESS_KEY" \
    -H "x-amz-security-token: $AWS_SESSION_TOKEN" \
    -H "anthropic-workspace-id: $ANTHROPIC_AWS_WORKSPACE_ID" \
    -d '{"state": {"type": "enabled"}}'
```

The path `/v1/organizations/compliance_settings` and the body match the Claude API version. The differences are the host, the `--aws-sigv4` and `--user` options that sign the request, the `x-amz-security-token` header carrying the session token, and the `anthropic-workspace-id` header. Setting `state` to `enabled` also begins capturing organization activity events.